**Q: Am I right that in the workflow from Anthropic's comps-analysis skill, collecting the data is the longest stage?**

That's right. The comps-analysis skill in Anthropic's financial-services repository lays out six steps for building a comparable company analysis, each with a time estimate, and gathering data has the largest at 60-90 minutes. In order, the steps are: set up structure (30 minutes), gather data (60-90 minutes), build formulas (30 minutes), add statistics (15 minutes), quality control (30 minutes) and documentation (15 minutes). Adding statistics and documentation are the two shortest stages.